**Q: I'm new to this. `claude plugin list` works and just shows a note about an unreadable record, but `claude plugin update` refuses to run. Are those two separate problems?**

They're one problem reported in two forms. When `installed_plugins.json`, the file holding Claude Code's plugin install records, contains a record the running Claude Code version can't read, `claude plugin list` prints the message as a `Note:`. Three other commands refuse, each with its own prefix before the same text:

- `claude plugin install`: `Plugin "<name>" was not installed:`
- `claude plugin uninstall`: `Plugin "<name>" was not uninstalled:`
- `claude plugin update`: `Plugin "<name>" was not updated:`

The shared text is `installed_plugins.json holds a record under "<id>" that this version of Claude Code cannot read`. Running `claude update` is the first fix to try.